**Our stack runs on Google Cloud, and our org uses ZDR. Can we use Managed Agents session budgets, and does ZDR cover them?**

Session budgets, the optional spend caps on Claude Managed Agents sessions, are available in beta on three platforms: the Claude API, Claude Platform on AWS, and Claude Models on Google Cloud (Anthropic managed). The last one is the Google Cloud offering that supports them.

ZDR (zero data retention) is a separate matter. Managed Agents is not eligible for ZDR, with one exception: self-hosted Managed Agents under Legacy ZDR. Sessions are stateful resources, and their transcripts persist until you delete them, so removing a transcript is an action you take yourself.